**Checking limits and getting more usage in Claude Code**

After a plan limit blocks you in Claude Code, you may want to know when access returns, add usage, or raise the limits themselves. Higher base limits come from upgrading your plan at claude.com/pricing. Extra usage can be purchased on Pro, Max, and Ultra, or requested from an admin on Team and Enterprise, by running `/usage-credits`. Your limits and their reset times appear when you run `/usage`.